Projection Assumptions and Scenario Analysis each get their own word target in Task 5 (Report Assembly) of the initiating-coverage skill, part of Anthropic's financial-services repository. Projection Assumptions should run 2,000-3,000 words and give product-by-product and region-by-region detail. Scenario Analysis should run 1,500-2,000 words and state specific parameters for the Bull, Base and Bear cases.